`dashboard_crc:read:admin`, `dashboard_home:read:admin`, `dashboard_im:read:admin`, `dashboard_meetings:read:admin`, `dashboard_webinars:read:admin` and `dashboard_zr:read:admin` are six admin read scopes among Zoom's classic OAuth scopes. Each covers one part of the Dashboard's data. The classic-scopes reference in the partner-built Zoom plugin for Claude (anthropics/knowledge-work-plugins) lists them under the Dashboard heading, next to the two broad scopes `dashboard:read:admin` and `dashboard:master`.